**Checking a stored vault credential from the shell**

With the shell variables `VAULT_ID`, `CREDENTIAL_ID` and `ANTHROPIC_API_KEY` set, one curl command reads a credential's record from a vault through the Claude API:

```bash
curl https://api.anthropic.com/v1/vaults/$VAULT_ID/credentials/$CREDENTIAL_ID \
    -H 'anthropic-version: 2026-10-21' \
    -H 'anthropic-beta: managed-agents-2026-04-01' \
    -H "Authorization: Bearer $ANTHROPIC_API_KEY"
```

The JSON that comes back describes the credential without any sensitive fields. This GET request is the beta endpoint named Retrieve a Credential.